**What goes in the `{destination_id}` slot when testing a telemetry destination? The collector's URL?**

It takes the destination's ID, a string that starts with `tdst_`, and a collector URL doesn't belong there. `destination_id` is the only path parameter of the Claude API's beta Test a Telemetry Destination endpoint:

```
POST /v1/organizations/telemetry_destinations/{destination_id}/test
```

The ID selects which of your organization's telemetry destinations receives the test span. If the value you are about to paste doesn't begin with `tdst_`, you have copied something other than a telemetry destination ID.